Moving between typing and talking without having to start over is the aim behind one default in the Claude apps. If the last model someone used in text chat was Claude Sonnet, for example, a spoken conversation opens on Claude Sonnet as well. Carrying over the most recent text chat model is how Claude's voice mode has chosen its default as of Anthropic's July 23, 2026 update.